Per-day counts of new users, meetings, participants and meeting minutes appear together in one Zoom REST API response, as illustrated by the Reports reference of the partner-built Zoom plugin for Claude in anthropics/knowledge-work-plugins. Entries in a `dates` array carry `date`, `new_users`, `meetings`, `participants` and `meeting_minutes`. The illustrative entry holds sample values only: `"2024-01-15"`, 5, 25, 150 and 3600, in that order. This response shape belongs to the Daily Usage Report, requested with `GET /report/daily`.